A car dealership's Claude-powered lead qualifier went from 60 to 68 percent passing after a prompt edit. The eval has 25 unread test cases, each run twice, and the developer is ready to celebrate.

An eight-point move sits inside the noise at that size. For a binary pass-rate eval, the half-width of the 95% confidence interval is roughly `1/sqrt(n·reps)`, where `n` is the number of test cases and `reps` is how many times each prompt is repeated.

| Test cases | Reps | Half-width |
|---|---|---|
| 25 | 2 | about ±14 points |
| 50 | 2 | about ±10 points |

Test size and reps are two knobs on the same dial, so either more cases or more repeats narrows the interval. When setting up eval hill-climbing, the developer should work out this figure for the actual set and then choose both numbers.